A new hire at a clothing retailer proposes reorganizing the repository of its Claude-based sizing advisor. An evaluation framework he used at his last job expects its own folders and wrapper classes, and he assumes quality can't be measured without them. The change would touch code that works today.

Building an eval for a Claude app does not call for imposing a framework. An eval needs a set of input examples, a way to run the app on each, and a way to grade each output. The approach, which `/claude-api build-eval` also follows, is to read how the codebase is already structured and fit the eval into it. If the retailer keeps utility scripts in one directory, a plain Python runner can sit beside them and call the advisor's existing entry point. If the team works through pytest or a CLI, the eval can take that form.